`option.WithMaxRetries()` configures or disables retries in the Anthropic Go SDK, where the default is 2. Passed to `anthropic.NewClient`, it sets the default for all requests, and `0` turns retries off. Passed after the params of a method call, it overrides the setting for that request.

```go
client := anthropic.NewClient(
	option.WithMaxRetries(0), // default is 2
)

client.Messages.New(
	context.TODO(),
	anthropic.MessageNewParams{
		MaxTokens: 1024,
		Messages: []anthropic.MessageParam{
			anthropic.NewUserMessage(anthropic.NewTextBlock("What is a quaternion?")),
		},
		Model: anthropic.ModelClaudeOpus5_6,
	},
	option.WithMaxRetries(5),
)
```